Requests from a brewery's inventory assistant normally go to an alternate API host, which the developer set with `ANTHROPIC_BASE_URL`. She then added `--profile work` to an `ant` CLI command and wondered where that request went.

In general, `ant` can be pointed at another host with `ANTHROPIC_BASE_URL` or with `--base-url`. In the latest version of `ant`, passing `--profile` without piping in a key or token makes API requests ignore the variable. The destination is then chosen in this order:

1. The `--base-url` value, if she passes the flag.
2. The `base_url` stored in the profile.
3. `https://api.anthropic.com`, if the profile has no `base_url`.

Her `work` profile stores none, so the request went to `https://api.anthropic.com`. Passing the flag restores her host:

```bash
ant --profile work --base-url "$ANTHROPIC_BASE_URL" models list
```